**Q: How do I know why a candidate got a given score?**

The hiring-screener skill in Anthropic's small-business plugin tells Claude to find and quote the application line that speaks to each rubric criterion, then show you each candidate's per-criterion score with its quote:

```
Criterion: Commercial rooftop unit experience (weight 35)
Score: 3
Evidence: "Serviced 40+ rooftop package units across 6 retail sites,
          Carrier and Trane, 2021-2025" — Candidate 7, current role
```

Its fair-screening reference states, "A score with no quoted evidence is an impression, not a screen." It credits showing the work with three effects: you can disagree specifically rather than vaguely, you can explain the process to a candidate who asks why, and the ranking stays honest because a score with nothing to quote is visible immediately.